Four servers on Docker Compose power a museum's audio-guide scripting tool, built on self-hosted Claude Managed Agents. They share a database through the PgBouncer connection pooler in transaction mode, which the developer must leave before upgrading to release 0.20.0. He wants to know how many database connections to make room for first.

The allowance is per server: 29 connections on Docker Compose, or 58 on Kubernetes. It has to be available both in the database and in any pool. His four Compose servers need 4 × 29 = 116 connections; four servers on Kubernetes would need 232.

Once the limits are high enough, he picks one of two routes. A direct connection points the servers' connection string at the database itself, while session mode keeps PgBouncer and changes its mode. Requests can fail during either switch, so a quiet period is the right moment.